A Claude user in Manchester believes Anthropic has fallen short of a legal duty and is unsure whether the ordinary support chat is the right place. Anthropic offers region-specific channels. Users in the UK can use "Report a concern" to report non-compliance with UK OSA duties. That covers illegal content safety duties, content reporting obligations, freedom of expression and privacy, and Anthropic's use of proactive technology in breach of its Terms of Service. Users in the EU have a designated single point of contact under the DSA, described under "Designated point of contact for users in the EU." Users in Australia can report non-compliance with the DIS Standard, and learn about the eSafety Commissioner's role and functions, through "Report a Concern: Australian DIS Standard compliance."